During a code review at a bus-timetable startup, someone flags the string `files-api-2025-04-14` in the PHP module that uploads route notices for Claude and asks whether it is still needed.

That string is the beta header that older Claude Files API code sends with its requests. The Files API has since come out of beta, so the module can move to `$client->files` in the Anthropic PHP SDK and drop the header, as long as the SDK is version 0.43.0 or later:

```php
use Anthropic\Core\FileParam;

$file = $client->files->upload(
    file: FileParam::fromResource(fopen('route-notices.txt', 'r'), contentType: 'text/plain'),
);
```

One response detail differs after the move. Requests sending the old header get `expiresAt` back only when an expiry is set, while requests without it report `null` for a file with no expiry.